# A pairing session: setting up Claude async tools in Python

*Two engineers are building a test agent on the Claude Messages API. With async tools, a slow call is answered as `"running"` and completed by a later `tool_result`.*

**Ines:** Where do I mark `run_tests` as async?

**Tom:** Nowhere. It's a normal custom tool, though the description can mention that it's slow. The one addition to `tools` is the wait tool.

```python
tools = [
    {"name": "run_tests",
     "description": "Run the test suite of one package. A run takes minutes.",
     "input_schema": {"type": "object", "properties": {"package": {"type": "string"}}, "required": ["package"]}},
    {"type": "wait_20261101", "name": "wait", "max_wait_seconds": 600},
]
```

**Ines:** So the API enforces those 600 seconds?

**Tom:** It tells Claude the limit. Applying it is our code's job.

**Ines:** Which client?

**Tom:** Anthropic's example uses the synchronous one, with a thread pool for slow work.

```python
client = anthropic.Anthropic(max_retries=10)
executor = futures.ThreadPoolExecutor()
response = client.messages.create(model="claude-opus-5-6", max_tokens=16000, tools=tools, messages=messages)
```

The SDK's default is 2 retries, and with that a short overload could end the loop in the middle of a test run.

**Ines:** What happens to each response?

**Tom:** We print its `text` blocks and take one of three paths. A `stop_reason` that is neither `tool_use` nor `end_turn` ends the loop, and that response stays out of `messages`; `max_tokens`, for instance, can cut a tool call short. If there are calls, we answer them. If there are none, Claude ended its turn.

**Ines:** And we exit?

**Tom:** Not while tests may still finish. We wait up to `MAX_IDLE_SECONDS`, which is 1800 in the example and separate from the 600-second cap on one hold. Late results go out as a `user` message, and with none we exit. Our idle limit has to exceed our slowest tool's run time.